Claude in Chrome asks for approval before clicking "send," "publish," "post," "submit," or similar action buttons. The approval step covers sending emails, posting to social media, submitting forms and messaging others on the user's behalf. A person who hands Claude a browser task therefore gets a request to approve before any of these buttons is clicked. The extension is available to all paid plan users.